**Q: Our offboarding script removes people from Claude Enterprise and their accounts are deleted later. That cleans up the plugins they made, doesn't it?**

It does not reliably do so. Removing a member from a Claude Enterprise organization leaves their plugins in place. They remain in the Plugins API inventory under the member's `user_id`, and the `owner_user_id` filter still finds them. They can also stay in the inventory after the account itself is deleted.

Because the plugins remain visible, you can review a departed member's content and remove it yourself. Find the plugins with the `owner_user_id` filter, then call `DELETE /v1/organizations/plugins/{plugin_id}` using an Enterprise Admin API key with `write:plugins`. A member-owned plugin can be deleted this way when its marketplace source is `manual`.